There is no need to wait for a Microsoft 365 administrator before using Claude for Outlook on the email you have open. On the setup screen, choose "Continue without mailbox access", keeping in mind that features beyond that email remain off until the administrator approves access or assigns you. To get the admin link or request again later, look for the warning button at the message box, in the same row as the + button. It also holds Retry, meant for once the administrator has acted.